A cloud administrator at a regional bank must deliver different settings to different users of the Claude Office add-in. Some settings are short text values and others are nested lists, and she wants to know what each delivery route costs her to write and what it can hold.

The bootstrap guide in Anthropic's claude-for-msft-365-install plugin (anthropics/financial-services repository) compares the two routes.

Extension attrs are per-user attributes that she writes with `az rest PATCH`, once per user. On Anthropic's app they carry only eight listed keys, and each value is a flat string of at most 256 characters.

A bootstrap endpoint is an HTTPS service that she writes and hosts. It can carry any JSON, including arrays, nested values and base64.

Her short values can go in attrs if they are among the eight keys. Her nested lists fit only in the bootstrap response.